**Metric specification: `refused_turns` for a fleet of Claude Managed Agents sessions**

**Purpose.** This counter, named and owned by our application, records how many agent turns ended in a refusal. It feeds a weekly chart for the team that maintains the agent's prompts.

**Input.** The collector subscribes to `session.status_idle`, the Claude Managed Agents event that reports a refused turn. A collector that ignores this event produces a chart that reads zero.

**Condition for counting.** An idle event qualifies when `stop_reason.type` is `refusal`, or `stop_details.type` is `refusal`, or both are. One match is enough. The collector must not require agreement, since the platform can signal a refusal through a single field.

**Unit of measure.** The counter measures turns, not events. In sessions that use async tools, idle events that arrive later can repeat a refusal that was already reported. The collector therefore keeps its own record of which turns it has counted and increments once for each. Anthropic's "Script and thread rules for async tools" gives the rules for these repeats, and the deduplication logic must be reviewed against them.

**Labels.**

- `async_tools`: whether the session uses them, so that a deduplication bug shows up as a gap between the two groups.
- `deployment`: self-hosted or not. On self-hosted Claude Managed Agents, our server can request a fallback model for us, through the feature called Model fallback. A fallback model is another model that takes over a refused request. Splitting the chart lets readers view those deployments separately.

**Acceptance check.** Feed the collector one qualifying event, then a repeat of it for the same turn. The counter must rise by exactly 1.